**The wait tool belongs on a thread's create request**

The wait tool, which Claude calls to wait on running async tool calls, must be declared on the create request of a message thread in the Claude Messages API. The create request starts the thread, and each later request is a continue request, which can't send `tools`. If the wait tool was left out, replay the conversation in a new create request that declares it. Doing so changes `tools`, so on some models you leave out the `thinking` blocks.